**Migration guide for the Anthropic C# SDK, version 13**

The migration guide in the Claude API docs is what developers follow to upgrade the Anthropic C# SDK to version 13. SDK stands for software development kit, and the C# one is kept in the `anthropics/anthropic-sdk-csharp` repository. That repository also carries a short page titled "Migration guide", but the page only refers readers to the guide in the Claude API docs and lists no upgrade steps of its own.